**Comparing teable-app-builder and teable-assistant-ops**

The Teable plugin for Claude, made by Teable, ships with a connection to mcp.teable.ai and two further components, teable-app-builder and teable-assistant-ops. Both components rely on the `teable` CLI, a command-line tool, but they differ in scope.

| | teable-app-builder | teable-assistant-ops |
|---|---|---|
| Purpose | To build, change, run and publish a Teable app | To operate Teable projects |
| Works on | An App Builder app, which is Next.js on Teable data | Tables, fields, views, records, SQL queries, automations, headless routines and apps |
| Tool | The `teable` CLI | The `teable` CLI |
| Stated setting | The user's machine, in place of the in-app chat | An environment that can run shell commands, which is required |

The narrower of the two is teable-app-builder. Its subject is a Teable app, and it covers four actions on that app: building, changing, running and publishing. The plugin's listing presents it as an alternative to the in-app chat, with the work done from the user's own machine.

By contrast, teable-assistant-ops spans eight kinds of things in a project, from tables and views to automations and headless routines. Apps appear on its list too, so the two components overlap there. The listing uses the verb "operate" for teable-assistant-ops, whereas it describes teable-app-builder in terms of building and publishing an app.

The third included part, labeled Teable, is described by its endpoint alone: it connects to mcp.teable.ai.